Ingrid is a contractor putting a museum's exhibit-lookup MCP server online so that guides can use it from the Claude app. She is comparing hosting services, and the one she's trying asks which port her program listens on.

A hosted MCP server belongs on a hosting service that handles HTTPS, since the Claude app needs a public HTTPS URL. The service passes each request on to the server's port. For a server built with the MCP Python SDK, that port is 8000 by default, so Ingrid sets 8000 in the service's settings. The number doesn't go in the public URL, because the Claude app connects only on the standard HTTPS port. Before deploying, she should have added sign-in and set `host="0.0.0.0"` and `allowed_hosts`. The SDK's deployment guide covers the other settings.